**I echo assistant turns back verbatim already. What else does "append-only" require for Claude's preserved thinking?**

Verbatim assistant turns are habit one of three. The second concerns `system` and `tools`: build them a single time when the conversation starts, then send that same copy with every request rather than regenerating them. The third concerns updates: anything new goes in a new message at the end of the conversation, and once it's there you leave it there on later requests. Both habits exist because models with preserved thinking, such as Claude Sonnet 5.6 and Claude Haiku 5.5, run a prefix check that fails when `system`, `tools`, or an earlier message differs from what came before a thinking block when Claude wrote it.